Newly hired as a marketer at a car rental firm, Lucía has inherited an analytics setup that someone else built. She does not yet know which projects exist, which goals were defined or which audience segments her predecessor created, and she wants to find them from Claude.

The Contentsquare plugin in the Claude marketplace includes tools named for this kind of lookup. Three are search tools: `searchMappings`, `searchGoals` and `searchSegments`. Alongside them are `getPageGroupsForMapping`, whose name ties page groups to a mapping, and `list-projects`, which is the only tool in the list of 21 written in lowercase with a hyphen. Contentsquare is an experience analytics platform for digital businesses, and its listing says users ask Claude natural language questions about their analytics.